A legal operations lead is about to walk three colleagues through setup and wants to tell them what happens once the questions end. In the `commercial-legal` plugin of Anthropic's claude-for-legal repository, the cold-start-interview skill gives Claude a five-step closing sequence after it writes the practice profile, the file holding the team's playbook:

1. Show a summary, not the whole file, and ask what it got wrong.
2. Prompt the user to connect a research tool before the first contract review.
3. Propose starter skills based on the pain point the user named. Someone who said renewals sneak up on them is offered the renewal tracker.
4. Offer a test run: "Want to throw a contract at me and see how I do with the playbook I just learned?"
5. Close with a note that anything answered can be changed.